**Publishing an artifact from a network location**

To publish a file that lives on a network share as an artifact, a Claude Code user needs it on a mapped network drive, and that drive must have been added with `--add-dir`. Otherwise a file under a `/net` automount or a `\\host\share` path is turned away. This restriction on artifact publishing came with Claude Code 2.1.284.